**Keeping unreviewed prompts away from production in Managed Agents**

Any key in the workspace can call `agents.update`, and Managed Agents has no built-in approval workflow on that call. A service that opens sessions with `agent=AGENT_ID` therefore receives whatever version is latest. To keep new versions invisible until someone promotes one, have production send an explicit version on `client.beta.sessions.create` (Anthropic Python SDK). This practice is called pinning.

```python
# bare ID: latest version
client.beta.sessions.create(agent=AGENT_ID, environment_id=ENV_ID)

# pinned: exact version
client.beta.sessions.create(
    agent={"type": "agent", "id": AGENT_ID, "version": 1},
    environment_id=ENV_ID,
)
```